Subtitles from a film-translation service read better before last week's agent edit, according to one of its editors. The developer would like to rerun that older setup on a newer model, leaving everything else as it was back then.

An `agent_with_overrides` object in Claude Managed Agents (beta) can name the version it builds on. Agents are versioned resources. Put `version` beside the agent's `id` to target a specific one, or leave `version` out to use the latest. Any of `model`, `system`, `tools`, `mcp_servers` and `skills` that you include is then applied on top of that version, for this session only.

```python
session = client.beta.sessions.create(
    agent={
        "type": "agent_with_overrides",
        "id": agent.id,
        "version": 1,
        "model": {"id": "claude-opus-5-6"},
    },
    environment_id=environment.id,
)
```

In this Python call, the system prompt, tools, MCP servers and skills are all inherited from version 1, because they are omitted.